A Go service for a marine salvage firm must show the coordinating AI worker in a header and its helpers in a table below. The developer has been guessing the coordinator by name, which broke when someone renamed it.

In Claude Managed Agents (beta), the list of a session's threads includes the primary thread, and the parent field identifies it. That field is empty for the primary thread, and every other thread is a child thread. In Go the test is whether `ParentThreadID` equals `""`.

Teammates using other SDKs need different spellings. The field is `parent_thread_id` by default, `parentThreadId` in Java, `parentThreadID` in PHP, and `ParentThreadID` in C# as in Go. The empty value is `null`, appearing as `None` in Python and Rust, `nil` in Ruby and `Optional.empty()` in Java.